Every `tool_use` block in a Claude API response carries three values: the tool's name, a unique `id` and the structured `input`. Running the tool is the job of the developer's code. That code then returns the output in a `tool_result` block and copies the `id` into that block's `tool_use_id` field. In Python, where `run_tool` is the application's own function for executing a tool by name:

```python
for block in response.content:
    if block.type == "tool_use":
        result = run_tool(block.name, block.input)
        tool_result = {
            "type": "tool_result",
            "tool_use_id": block.id,
            "content": json.dumps(result),
        }
```